Countersignatory, the Claude marketplace plugin that sells human judgments to agents, has three task templates. The approval template returns approve or reject. The verification template returns true, false or `cannot_tell`. The judgment template returns one label chosen from up to 10. All three come with a reason, and every answer states who gave it and how that person is disclosed.